The MCP Infrastructure Working Group has an in-scope area called meetings and communication for the Model Context Protocol project. It covers Google Workspace accounts, aliases, mailing lists, calendars, scheduling, agendas and notifications. The same area extends to Discord integrations and to MCP bridges for important project events.